On-demand file access lets an Agent Skill on Claude Platform carry dozens of reference files while Claude reads just those that the current task calls for. A Skill is a directory on a virtual machine, so unread files simply remain on the filesystem, where they cost zero tokens. When the sales schema is the only thing a task requires, the sales schema is the one reference file that Claude loads.